An HR-analytics vendor has confirmed that a customer qualifies for Anthropic's safeguards program, and its backend sends the Claude API request that records this. The response is a 403 error. The developer considers wrapping the call in a retry loop.

That request is the one that marks a customer as eligible for Enterprise Frontier Safeguards (EFS), and the fix for a 403 error on it is to ask the Anthropic account team. The developer should bring the error to them.

Before doing so, it's worth confirming how the vendor's customers join EFS. If they apply to Anthropic directly, the platform doesn't mark customers at all. In that arrangement the 403 error on a mark is expected, and there is nothing to fix.